**How should I read `breaking-changes` output on a state-migration pull request for the Anthropic Terraform provider?**

The CI job plans the base branch's state under the pull request's head, so a missing state upgrader appears as `rejected` at the `live` stage, with an error about reading or upgrading state. It also hands the head the base's configurations, which means a changed type, shape or name gets reported however good the migration is. REVIEW.md in anthropics/terraform-provider-anthropic therefore tells reviewers to match every finding to the declared change by resource type and path, and to report any finding left over. Evidence that the migration works comes from what the pull request shows, not from the job.